A project that wants to speed up its Claude API calls needs a way to check that answers stay as good after each change. Without an eval, changes remain proposals and any timings are labeled "quality not checked". Where the project lacks an eval, one can be built with this command:

```
/claude-api build-eval
```